**Staying on an older model behind a gateway**

A QA lead's company reaches Claude through a Claude apps gateway. Her team is halfway through a test-writing project on an older Sonnet and wants to finish on that version. After updating Claude Code, she suspects that the default has moved.

Claude Code 2.1.352 (December 17, 2026) did update the Claude apps gateway defaults. To stay on an older model, she sets the variable for its family: `ANTHROPIC_DEFAULT_SONNET_MODEL` for Sonnet or `ANTHROPIC_DEFAULT_OPUS_MODEL` for Opus.

To see which versions are available to her, she runs:

```
/model
```

The same release improved `/model` behind a Claude apps gateway so that it shows the Opus, Sonnet and Haiku versions that the gateway offers.